"Claude Models on Google Cloud (Google managed)" is the name that Anthropic's docs use for Claude on Google Cloud Vertex AI. A similarly named offering, "Claude Models on Google Cloud (Anthropic managed)", is separate, and its feature availability is described apart from Vertex AI's. A statement about what Vertex AI supports, such as its limit to the basic `web_search_20250305` web search tool, describes the Google managed offering.